**Claude Code sub-agents and Fable 5 refusals**

Claude Code handles a Claude Fable 5 refusal at the level of the individual sub-agent. A refusal here means that Fable 5's safety classifiers blocked a request. Only the sub-agent that hits the refusal falls back to Opus, and the rest of the session continues on Fable 5. A fallback in one sub-agent therefore does not change which model the other parts of the session use.